**Ruby SDK. If the server won't start a workflow in Claude Managed Agents, is there a dedicated "rejected" event?**

A refused start shares `workflow_run.error` with errors from actual workflow runs. The event appears on the stream of a session whose agent has dynamic workflows turned on, and it includes an `error` field (`Error` in C# and Go).

Check `workflow_run_id` before using it, since it's empty when no run was created. Ruby shows that as `nil`. The raw value is `null`, Python gives `None`, Java gives `Optional.empty()`, and Go gives `""`. A run that was created and then ends in error also gets this event, before its `workflow_run.status_ended`. Managed Agents is in beta, using the header `managed-agents-2026-04-01`.